**Questions and answers: how long agent context lasts and how to undo it**

The answers below come from the agent memory guidance in Anthropic's "Zero Trust for AI Agents" guide.

**Can one conversation affect another?**
It can if memory isolation is missing. Isolation means strict boundaries between sessions and users. Without it, poisoned context from one conversation may influence later interactions, and a session that has been compromised may access data from earlier ones. Session isolation limits how long a successful poisoning attempt persists.

**Should stored context be kept forever?**
The guide recommends against that for sensitive and unverified material. A context retention policy assigns time-to-live values and expires unverified memory automatically, which prevents poisoned content from remaining active indefinitely.

**Does all context get the same lifetime?**
No. High-risk context should have shorter retention periods. The guide's examples are external inputs and unverified tool outputs.

**What is the default for server-side retention?**
For enterprise deployments, the guide states that server-side retention defaults to 30 days.

**How can a bad edit be undone?**
The guide describes checkpoints, which capture the state before each edit. The rewind feature uses them to roll back to a known-good state, and it is triggered by pressing Esc+Esc or entering `/rewind`.

**Does rewinding restore everything at once?**
It does not have to. Code changes and conversation state can be restored independently, so a user may bring back the code alone, the conversation alone, or both.